Naming the wrong install during a Helm upgrade of a Claude Enterprise MCP tunnel can replace a research preview deployment. If the named install runs chart 2 from the research preview, chart 3 must not go on top of it, so compare the install with the earlier versions first. The risk is concrete for anyone who applies `helm template` output or uses Argo CD, since neither blocks the replacement.